`max_list_cost`, the spend cap in a Claude Managed Agents session budget (beta), must stay above the list cost the session has already consumed. A `sessions.update` call that lowers it to that amount or below is rejected with a 400. Thanks to this rule, an update can never wedge a session against its own spending history. For a session that has spent $0.12, this Python call asking for a one-cent cap fails:

```python
client.beta.sessions.update(
    session.id,
    budget={"type": "limit", "max_list_cost": {"currency": "USD", "amount": "1"}},
    betas=["managed-agents-2026-04-01"],
)
```